`String` overloads on builder methods in the Anthropic Java SDK call the `of(...)` factory method for you. Builder methods that take an enum-like type such as `Model`, an open class that can hold any string, often have such an overload. In this Claude API request, passing a placeholder model name as a plain string gives the same result as wrapping it in `Model.of`:

```java
import com.anthropic.models.messages.MessageCreateParams;

MessageCreateParams params = MessageCreateParams.builder()
    .model("some-new-model") // same as .model(Model.of("some-new-model"))
    .maxTokens(1024L)
    .addUserMessage("Hello, Claude")
    .build();
```